**I'm new to the Anthropic Go SDK. I want Claude to get a database tool only while my database is connected. Do I need to switch anything on first?**

Yes. The tool runner's `AddTools`, `AddToolParams`, `RemoveTools` and `RemoveToolsByNames` methods need the `inline-tools-2026-09-15` beta, and the runner will not add it on your behalf. List it in `Betas` inside `BetaMessageNewParams`, then call the methods as you iterate over the runner's messages:

```go
runner := client.Beta.Messages.NewToolRunner([]anthropic.BetaTool{readFileTool}, anthropic.BetaToolRunnerParams{
	BetaMessageNewParams: anthropic.BetaMessageNewParams{
		// ...
		Betas: []anthropic.AnthropicBeta{anthropic.AnthropicBetaInlineTools2026_09_15},
	},
})

for message, err := range runner.All(ctx) {
	// ...
	if db.JustConnected() {
		runner.AddTools(dbQueryTool)
	}
	if db.JustDisconnected() {
		runner.RemoveTools(dbQueryTool)
		// or, by name: runner.RemoveToolsByNames("db_query")
	}
}
```

Here `db` stands for your own connection object and `dbQueryTool` is a `BetaTool` named `db_query`.